# Troubleshooting: Cowork reports a missing requirement in the Claude desktop app on Linux (beta)

**Background.** Cowork is the part of the Claude desktop app meant for longer agentic work. On Linux, where the app is in beta, Cowork runs its tasks in a virtual machine hosted with QEMU and KVM. When something that the virtual machine needs is absent, Cowork shows a message naming it.

**General rule.** Fix the named requirement, then restart the app. The requirements are checked a single time, at launch, so a running app doesn't notice a fix.

**Message: "Cowork requires QEMU"**

The QEMU and UEFI firmware packages are missing. `apt install claude-desktop` normally brings them in as recommended packages, but an install with `--no-install-recommends` or a minimal image skips them. Install the packages that the message lists:

| Architecture | Packages |
|---|---|
| x86_64 | `qemu-system-x86`, `ovmf`, `virtiofsd` |
| arm64 | `qemu-system-arm`, `qemu-efi-aarch64`, `virtiofsd` |

Ubuntu 22.04 is an exception: it has no `virtiofsd` package, and the app uses a bundled copy. Restart the app afterward.

**Message: "Cowork requires hardware virtualization (KVM)"**

Open the machine's firmware settings, turn on hardware virtualization, and start the app again.

**Message: "Claude doesn't have permission to use virtualization (/dev/kvm)"**

Your user needs to be in the `kvm` group:

```bash
sudo usermod -aG kvm $USER
```

Log out and back in after running the command. Join the group even if your desktop environment already lets you open `/dev/kvm`, because Cowork also needs `/dev/vhost-vsock`, which only members of `kvm` can open.